Kwame administers a Claude Enterprise organization and wanted to see whether anything had been flagged in the newest release of an add-on his team uses. Until then he had been messaging the author to ask.

He can call Get Plugin Version in the Claude API's Plugins API, `GET /v1/organizations/plugins/{plugin_id}/versions/latest`, and read the `content_scan` object. In the endpoint's example response that object has three fields, `status`, `assessment` and `reason`:

```json
{
  "content_scan": {
    "assessment": "warn",
    "reason": "credential_exposure",
    "status": "completed"
  }
}
```

The example shows a scan whose status is `"completed"`, whose assessment is `"warn"`, and whose reason is `"credential_exposure"`. These are sample values for one version. Kwame's script can print all three fields next to the version's ID.